A ferry operator's timetable assistant needs to answer faster, and its developer dreads a drawn-out interview about her limits. `/claude-api latency-optimize` asks about restrictions on Claude API changes a single time, as multiple choice. After the findings in its first reply, it makes one `AskUserQuestion` call with up to four questions, whose wording and options are fixed:

- **Can cost per task go up?**
- **How much can quality drop?**
- **Which latency metric matters most?**
- **Which requests?**

The first option of each is labelled "(Default)". A question is left out when her request already answers it or the code settles it beyond doubt, and the quality question is skipped when there is no eval. She can put a numeric target in the free-text answer. Nothing is asked of someone who wants documentation only or has gone away, and where the tool isn't available, the defaults are stated and work carries on.